**Images: recheck costs and coordinates for Claude Opus 5.6**

Sending images adds two items to recheck in a migration to Claude Opus 5.6: costs and coordinates. The step applies to Messages API code that starts from Claude Opus 4.6, Claude Opus 4.5 or Claude Opus 4.1. Requests that carry no images don't meet the condition, and the step isn't listed for migrations from Claude Opus 4.7 or later, or from Claude Sonnet 5, 5.5 or 5.6.